Organization controls for Claude plugins come in two forms. For chat and Cowork, an Owner gives each plugin one of four settings: **Not available**, **Available to install**, **Installed by default**, or **Required**. For Claude Code, an admin works in managed settings, which can allowlist or block marketplaces and force-install plugins.